Web search (`web_search`) and web fetch (`web_fetch`) split the work on Claude Platform when a user names a page but supplies no link. With both tools enabled in a Messages API request to a model such as `claude-opus-5-6`, Claude first runs a search to locate the named page or document. It then passes the URL from the search result to web fetch, which retrieves the full content. A prompt like "read the README from the anthropics/anthropic-sdk-python repository" takes this path. The behavior depends on both tools being enabled.